Tomás, the Owner of his agency's Claude organization, paired Slack on Monday, picked some channels, and closed the tab when a client called. On Tuesday his channel picks are gone, and Claude isn't answering mentions.

This is expected in setup for Claude Tag, which is Claude working in Slack channels on Team and Enterprise plans. Leaving before launch preserves the workspace pairing but drops whatever was chosen on the launch step.

Tomás returns to `claude.ai/admin-settings/claude-tag`, clicks **Resume setup**, makes his launch choices again, and clicks **Launch Claude Tag**. That click turns Claude Tag on, and from then on Claude answers mentions in the paired workspace. The page displays **You're set**, and **Done** takes him to the Claude Tag admin page.